A fitness-coaching company labels its usage rows by looking up each service account ID through the Admin API and attaching a friendly name. One lookup per workspace finds no match, although the ID clearly has usage attached. The affected workspaces, staging and production, both run workout-planning agents on Claude Managed Agents (beta).

The unmatched IDs belong to Anthropic-managed service accounts. Anthropic creates one such account, with an ID like `svac_...`, in each workspace where Managed Agents sessions run. Sessions started with a workspace key or by a deployment have their usage reported under it.

This account isn't listed alongside the service accounts that the company creates, and the Admin API's service account endpoints don't return it. The labeling code needs its own entry for each workspace's ID, which the **Account** filter on the Claude Console's Usage page lists.